**Narrowing a federation rule from every workspace to a few**

To stop a federation rule from being enabled everywhere, the Anthropic Terraform provider needs two arguments applied together on the `anthropic_federation_rule`: a `workspace_id` for the rule, and `false` for `applies_to_all_workspaces`. The outcome isn't necessarily one workspace. The rule remains enabled in each workspace that appears in `workspace_ids`, and other entries may be there besides the ID you just supplied.

```hcl
workspace_id              = "wrkspc_00000000000000000000000"
applies_to_all_workspaces = false
```